# Decision guide: adapting the OpenShell demo to your own agent

The NVIDIA OpenShell demo in anthropics/claude-quickstarts runs Claude Managed Agents sessions in sandboxes governed by `policy.yaml`. Four choices affect how much that policy contains.

**Should the IDs in the API routes become wildcards?** Keep them specific. The file carries `SESSION_ID` and `ENVIRONMENT_ID` placeholders, which `on-work.sh` replaces before creating the sandbox. OpenShell checks a request's method and path, not its credentials. Given a wildcard, code in the sandbox could use the allowed routes to move data to any other session it held a credential for, including a session in someone else's organization. One wildcard remains: the work ID in the last two of the six routes. The same reasoning thus applies to the heartbeat and stop of other work items (session queue entries) in the environment.

**Can the design assume the session token is hidden from the agent?** The demo's README says to assume it is readable. The worker holds it in memory, and the agent's shell runs arbitrary bash as the same user. The token lets the agent stop its own work item and send its own session any event the token allows, beyond tool results.

**Should web tools or MCP servers be added?** They fall outside the policy, because tools on Anthropic's side do not go through the sandbox. The demo's agent file has `web_fetch` and `web_search` turned off, leaving the sandbox as the only network route. An added MCP server is a further route.

**Should gateway overrides be enabled?** The gateway, OpenShell's local service for creating sandboxes, can overrule the file in two ways, both off by default. A global policy takes the place of every sandbox's policy, and automatic approval adds rules drafted by OpenShell from blocked connections.